The 1.1x multiplier in Claude data residency pricing applies to Claude 4.6 and later models when inference is limited to US infrastructure. It covers input tokens, output tokens, cache writes and cache reads alike. This Python SDK request to Claude Opus 5.6 is billed at the higher rate:

```python
client = anthropic.Anthropic()

response = client.messages.create(
    model="claude-opus-5-6",
    max_tokens=1024,
    inference_geo="us",
    messages=[{"role": "user", "content": "List three uses for a hash map."}],
)
```

Sending `inference_geo="global"` instead lets inference run in any available geography at standard pricing.